**Options of `compact_20260112`**

Compaction on the Claude API (`compact_20260112`, beta header `compact-2026-01-12`) summarizes a long conversation and fires server-side when a token threshold is reached. It has three configurable options:

- `trigger`: the token threshold, 150K by default, with a minimum of 50K
- `instructions`
- `pause_after_compaction`

A developer can move `trigger` away from its default, but not below the 50K floor.